**Enterprise-managed MCP allowlist and denylist (Claude Code 2.0.22)**

The enterprise-managed MCP allowlist and denylist came to Claude Code in version 2.0.22, dated October 17, 2025. MCP is the open standard through which Claude Code works with MCP servers, and these two lists let an enterprise manage what is allowed and what is denied. The other change in 2.0.22 applied to the IDE, which received a toggle for enabling or disabling thinking.